Giving a Claude Sonnet 5 executor access to a Claude Opus 5.6 advisor takes one decision and two constants. The decision is the advisor's model ID, which sets the rates for advisor calls and must pair validly with the executor. The constants are the exact strings `"advisor_20260301"` and `"advisor"`. Together they form the minimal definition of the beta advisor tool on the Claude Messages API, with all three fields required, shown in the Python SDK:

```python
import anthropic

client = anthropic.Anthropic()

response = client.beta.messages.create(
    model="claude-sonnet-5",
    max_tokens=16000,
    betas=["advisor-tool-2026-03-01"],
    tools=[
        {
            "type": "advisor_20260301",
            "name": "advisor",
            "model": "claude-opus-5-6",
        }
    ],
    messages=[{"role": "user", "content": "Write a rate limiter in Go."}],
)
```